`arrayBuffer()` is the method that reads a downloaded file's content in the Claude API TypeScript SDK. It exists on the response object that `client.files.download(fileId)` returns. That object isn't the raw bytes, so a second `await` is needed to obtain them:

```typescript
const response = await client.files.download("file_011CNha8iCJcU1wXNR6q4V8w");
const bytes = await response.arrayBuffer();
```

Here `client` is an `Anthropic` instance. Both lines rely on the Files API, which is out of beta, takes no beta header, needs SDK 0.119.0 or later, and is unavailable on Amazon Bedrock and Google Vertex AI.